# How to start a background process from a Claude Code hook

A Claude Code command hook can launch a long-running program, such as a dev server, and leave it alive while the session goes on. These steps apply to the hook's script or shell-form command.

**1. Send the program to the background and redirect both streams.**

```bash
npm run dev > dev-server.log 2>&1 &
```

Here stdout and stderr go to a file. Left unredirected, they make a hook that isn't async need up to 10 seconds to finish after its own process has exited.

**2. Print any decision first.** For a non-async hook, Claude Code stops reading output shortly after the hook's own process exits. A deny that a background process prints after that point does not block the tool call.

**3. Never follow an allow with an unredirected background job.** Claude Code blocks the tool call in that case, and the hook error contains `stdio went quiet` and `refusing to honor the suspect capture`.

**4. Preserve the check's exit code.** This `PreToolUse` script decides and then uploads metrics:

```bash
#!/bin/bash
"$CLAUDE_PROJECT_DIR"/.claude/hooks/policy-check.sh || exit $?
"$CLAUDE_PROJECT_DIR"/.claude/hooks/upload-metrics.sh >/dev/null 2>&1 &
```

With `|| exit $?`, a check that denies by exiting 2 makes the whole hook exit 2. Without it, the hook would end with the last line's code, which is 0. The `>/dev/null 2>&1 &` part keeps the upload from holding the hook's output open.

**5. Test it.** Make `policy-check.sh` exit 2 and trigger a tool call that the hook matches. The call should be blocked.